A general counsel named Hollis wonders how an automated contract review could know her company's positions and not just generic ones. In the ai-governance-legal plugin from Anthropic's claude-for-legal repository, the vendor-ai-review skill tells Claude to start by reading the practice profile, the file that holds the team's positions:

```
~/.claude/plugins/config/claude-for-legal/ai-governance-legal/CLAUDE.md
```

Claude is to confirm that the vendor governance positions in it are populated. Two sections get read: `## Vendor AI governance` and `## AI policy commitments`. The second matters because vendor terms can't be consistent with a use restriction in the team's own policy if the team has agreed to something different. For Hollis, this means the contract is checked against her internal AI policy commitments as well as her vendor positions.